# Design note: "thinking off" means different things in the Claude app and the Claude API

Thinking is the stage in which Claude works through a problem before responding, and effort is the level that sets how much thinking it applies. A team that tries models in the Claude app and then builds on the Claude API should not assume that both follow the same rules for disabling thinking.

Six models keep thinking on in the app: Claude Fable 5.2, Haiku 5.5, Sonnet 5.5, Opus 5.5, Fable 5.1 and Opus 5. No thinking toggle is shown for them, and lowering the effort level is the way to reduce how much they think. On the API, the same six fall into three groups.

**Always on: Fable 5.2, Opus 5.5, Fable 5.1.** These models think at every effort level on the API as well. A request fails with an error if it sets thinking to disabled or supplies a manual thinking budget through `budget_tokens`. Integrations should use adaptive thinking and set the effort level.

**Off within limits: Haiku 5.5, Opus 5.** The API accepts disabled thinking at effort levels `high` and below. Pairing disabled thinking with `xhigh` or `max` returns an error.

**Replaced by another setting: Sonnet 5.5.** Setting thinking to disabled returns an error on this model. The `between_tools` setting turns off upfront thinking, so that the model thinks only between tool calls, and total response time is the same or faster. An integration that currently runs with thinking off should adopt `between_tools` before switching to Sonnet 5.5.